Which workspace does this spending cap belong to? An engineering manager at a game studio asks this while going through the limits reported for her developers. Her infrastructure team manages the studio's Anthropic organization as code with the Anthropic Terraform provider, which is public beta software, and the figures come from its `anthropic_beta_effective_spend_limits` data source. The rows sit in the `items` list, and each row has a `scope` block and a `source` block. Both blocks offer a `workspace` variant with one attribute, the read-only string `workspace_id`. It holds the tagged ID of the workspace the spend limit applies to:

```
items.scope.workspace.workspace_id
items.source.workspace.workspace_id
```

The attribute is read-only, so her team reads it from the results rather than setting it. The data source's optional arguments are `max_items`, `period` and `user_ids`.